Looping over models such as `claude-haiku-5-5` and `claude-sonnet-5-5` until one stops refusing is not the right procedure for every declined Claude API request. Look at how the refused request was configured before choosing a retry path. One kind of request has its own refusal and fallback procedure, which takes the place of the model-by-model loop: a request that has Resumable Messages turned on.